**A colleague's isolation policy for one customer on Claude Platform on AWS has `"Resource": "*"` in its second statement. That looks like a mistake. Should I delete it?**

Delete it only if the role authenticates with AWS SigV4 alone. The per-customer workspace isolation pattern looks like this:

```json
{
  "Version": "2012-10-17",
  "Statement": [
    {
      "Effect": "Allow",
      "Action": "aws-external-anthropic:*",
      "Resource": "arn:aws:aws-external-anthropic:us-west-2:123456789012:workspace/wrkspc_01AbCdEf23GhIj"
    },
    {
      "Effect": "Allow",
      "Action": "aws-external-anthropic:CallWithBearerToken",
      "Resource": "*"
    }
  ]
}
```

The first statement confines the role to the customer's workspace. The second grants a single action, `CallWithBearerToken`, so the role can authenticate with an API key. That action does not bind to a workspace ARN, which is why the first statement's wildcard doesn't grant it and why it needs `"*"` as its resource.